The Messaging Framework in the guideline template of the Brand Voice plugin, which Tribe AI built for Claude Cowork, has three parts. The first is the primary value proposition, a core value statement in one sentence, followed by observed variations that each cite the document they came from. The second is a set of key message pillars. The third is competitive positioning, which says how the brand differentiates against named competitors and, against the status quo, why change is worth it.